Terraform isn't a way around the Claude Tag API's rules. A run is subject to the same rate limits, setting values and error codes as a direct request to that API, which is a beta open to Claude Enterprise organizations only. The piece that you can skip is the beta header. The Anthropic Terraform provider attaches `experimental-claude-tag-2026-10-21` itself, so the configuration doesn't set it.